**Is it safe to assume that every approval, denial, or tool result I send is followed by `session.status_idle`? I'm writing retry logic for a client of self-hosted Claude Managed Agents 0.20.0.**

That assumption isn't safe, and retries are where it can break. In 0.20.0, a repeated answer to a tool call might get no idle event. If you approve, deny, or send a result for a call that's already closed, `session.status_idle` might not follow.

Write the client so that it doesn't wait for `session.status_idle` after answering a closed call. Clients built against 0.18.0 that answer tool calls might need the same change before you upgrade, so review any code that blocks on that event after sending an answer.